**Two lines on a launch checklist**

The launch checklist for a bike-share operator's fleet-status assistant has one line that reads "test it." The developer wants to split that line into steps that prove different things. The fleet data comes from an MCP server that Claude Enterprise reaches through an MCP tunnel, with OAuth sign-in.

Two separate checks are available:

1. **Sign-in.** On a device that can reach the authorization endpoint (the identity provider's sign-in URL), connect the connector from your own connector settings in claude.ai. After you sign in and approve access, it shows as connected.
2. **Tools.** Test the tunnel with a tool call, which checks the MCP server's tools.

The first check covers OAuth sign-in, and the server's tools need the second. The developer writes both lines into the checklist, with the connection ahead of the tool call.